**`user` option (Claude Agent SDK for Python)**

`user` is a `ClaudeAgentOptions` field of type `str | None`, with a default of `None`. On POSIX platforms, it names the OS user account that the Claude Code subprocess runs as. The option changes the account only: Claude Code keeps the groups and the environment of the parent process, `HOME` included, and it runs in the directory given by `cwd`.

```python
from claude_agent_sdk import ClaudeAgentOptions

options = ClaudeAgentOptions(
    user="agent",
    cwd="/srv/project",
)
```